**Minimum steps to finish Claude on-call setup?**

One step is required: add a Slack channel or a channel-name prefix. Once that's in place, click the **Done** button at the top of the page to leave setup.

Here's the context. Claude Tag on-call, available on the Team and Enterprise plans, is set up at `claude.ai/oncall`. The page opens on setup cards for your organization's shared on-call. They cover what Claude needs for incident work, such as connecting monitoring and alerting tools, granting repositories, and picking the Slack channels Claude works in. Of those, only the channel or prefix is mandatory. A prefix is a name start like `incident-` that has Claude join matching public channels.